**Worked example: sorting three dependency updates for the Anthropic PHP SDK**

A maintainer looks after three PHP services that call the Claude API through `anthropic-ai/sdk`. Each service has a pending update, and the maintainer wants to know which updates affect the Claude API version. The rule is that every request uses an API version, and the PHP SDK's requests use whichever version was current when the SDK's major version came out.

*Service A moves between two releases that share a major version.* The API version follows the major version, so this service's requests stay on the API version they already use.

*Service B takes an update that only improves PHPDoc type definitions.* These are the non-runtime types written in doc comments. The package follows SemVer (semantic versioning) conventions and counts such improvements as non-breaking, so they can arrive without a new major version. The API version for Service B is unchanged as well.

*Service C upgrades from a release earlier than 1.0.0 to 1.0.0.* This update crosses into a new major version, which is how a PHP SDK user moves to a new API version. Release 1.0.0 is the first to use `2026-10-21`, so Service C's requests use that API version after the upgrade.

The maintainer treats A and B as routine updates. Service C is scheduled as a migration to API version `2026-10-21`.